After changing where his organization's monitoring data is sent, an on-call engineer at an online grocer usually waits and watches a dashboard to see whether anything turns up. He wants a deliberate check in his Rust deployment tool instead.

The Anthropic Rust SDK has a method for testing a telemetry destination: `test(TelemetryDestinationTestParams)` on the beta resource `client.beta().organization().telemetry_destinations()`. It sends `POST /v1/organizations/telemetry_destinations/{destination_id}/test`, so it targets one destination, named by `destination_id` in the path. Awaiting the call returns `BetaTelemetryDestinationTestResponse`. That is a type of its own, separate from the `BetaTelemetryDestination` that `create`, `retrieve` and `update` return on the same resource.

```rust
// params: TelemetryDestinationTestParams
// returns BetaTelemetryDestinationTestResponse
client.beta().organization().telemetry_destinations().test(params).await
```